**Q: Isn't effort purely a quality setting? I figured my response times and my bill for Claude Fable 5.2 wouldn't be touched by it.**

That's a misreading. On Claude Fable 5.2 (`claude-fable-5-2`), the effort parameter is the control for three things: thinking depth, latency and cost. Actual latency depends on thinking effort along with prompt length and output length, so the level you send shows up in response times too. For that reason, choose a level for each workload instead of fixing one value across your whole application. A multistep research agent and a short summarization endpoint can each get their own setting. The default on the Claude API is `high`.